Summer cleanup at a school district means clearing last year's curriculum projects out of claude.ai. Staff ask whether to delete or archive them. The developer who maintains the budget tool cares about the answer, because the tool looks up each project's department code long after the year ends.

Those codes are project tags, labels read and set through the Admin API project tag endpoints (beta, for eligible Claude Enterprise organizations). The two cleanup choices have different results:

- **Deleted:** requests for the project return a `404` error, so the endpoints can neither read nor change its tags.
- **Archived:** the tags stay readable and settable, as on any other project.

Archiving keeps the budget tool's lookups working. For projects that will be deleted anyway, the tool should read their tags beforehand, for example with `client.beta.organization.apps.projects.tags.retrieve` in the Python SDK.